Sam spent the morning with Claude Code tracking down a rounding bug in an invoicing script. His habit is to close the terminal, open a fresh one, and write the commit message from memory, which tends to lose why the fix took the shape it did.

The `/ship` command can commit the change, push the branch, and open the pull request. When a change was made with Claude, run `/ship` in that same session, because Claude writes the commit message from the session's conversation. Sam keeps the morning's session open and types:

```
/ship
```

Anyone who can see the pull request can read that commit message. The command needs Claude Code v2.1.333 or later for GitHub, and v2.1.348 or later for GitLab, Bitbucket, and Azure DevOps. In a public repository, `/ship` doesn't commit, so Sam would commit himself.